A cinema chain's engineer worries that an old, no-longer-loading add-on will make every future edit of the projection team's Slack setup fail.

It won't be examined. Update Bundle Plugins in the Claude Tag API (beta, Claude Enterprise organizations only) checks only added plugins, meaning ones that the Bundle doesn't already hold. A Bundle is the instructions and access attached to Slack channels or workspaces.

Each added plugin faces eight conditions: owner, marketplace, approval, content scanning, group settings, plugin setting, marketplace default and skills. The outcome is all or nothing. If one newcomer fails, the response is `400` with `plugin_not_available`, and no part of the request is saved.

On that error, the engineer should look at the IDs in `plugin_ids` that are new to the Bundle. One broader cause exists: organizations with restricted changes might be unable to add any plugin.